Before spending a week probing a tool that lets Claude implement fixes and refactoring on GitHub pull requests, a freelance penetration tester wants to read the vendor's rules for its vulnerability reward program. He opens the repository and looks for them.

The tool is Claude Code Action, kept in anthropics/claude-code-action and maintained by Anthropic. Under the heading "Anthropic Bug Bounty", the repository's security policy (SECURITY.md) says that Anthropic's Bug Bounty Program Guidelines are defined on its HackerOne program page. The policy file points to that page rather than listing the guidelines itself, so the tester goes to:

https://hackerone.com/anthropic

That address is where he reads the guidelines. For reporting a validated vulnerability in the action, the policy links separately to a HackerOne submission form.